**`content_delta` in a Managed Agents `event_delta`**

`content_delta` is the `type` of the `delta` object inside an `event_delta` event on the Claude API's Managed Agents (beta) stream. Its `content` is a text block, a partial element of the `agent.message` content array, shaped the same as in the buffered (final) event. The optional `index` says which array entry the fragment lands in. A new index means inserting the content as that entry; otherwise the content is appended to the existing entry.

```json
{
  "type": "event_delta",
  "event_id": "sevt_011CZkZGPp1iBcp4kaQSihUm",
  "delta": {
    "type": "content_delta",
    "content": {"type": "text", "text": "Your order"},
    "index": 0
  }
}
```